**Splitting planning and web reading between two models**

Web reading consumes many tokens, so a Claude Managed Agents team can hand it to inexpensive search workers running in parallel threads and reserve a frontier model for planning and synthesis. The multiagent config defines this two-model team. Each thread's `usage.list_cost` shows where the cost went, and a budget on the session guards against excessive fan-out. The Claude Cookbook named this design the orchestrator pattern in its July 2026 recipe "Orchestrator pattern: big models for planning, small models for execution."